A solar-panel installer has a back-office script that calls Claude in a hand-written loop, then runs whatever commands come back on an old laptop under the desk. When the laptop sleeps, the roof-layout estimates stop. The developer wants to own neither the loop nor the machine.

Claude Managed Agents, in beta on Claude Platform, covers both halves, and it runs them in two different places. The agent loop runs on Anthropic's orchestration layer. Separately, a container is provisioned for each session, meaning each run, as the agent's workspace, and that container is where the agent's tools execute.

To adopt it, the developer creates an agent config once with `POST /v1/agents`, stores the ID, and starts a session per estimate with `POST /v1/sessions`. The SDK sets the `managed-agents-2026-04-01` beta header automatically on `client.beta.agents.*` and `client.beta.sessions.*` calls.